**Design note: what you specify and what Claude Cowork works out**

When Claude Cowork builds a presentation from connected tools, the work divides into two parts.

**You supply the frame.** A good prompt states the decision the deck must support, lays out the path through your tools (where to start and which trail to follow outward), and lists the deliverables by name. Claude Academy's example asks whether a platform consolidation is paying off despite customer churn, starts Claude at a Q3 project tracker, and requests a PowerPoint deck of 12–15 slides with speaker notes, an Excel data appendix and a two-page Word brief. It also sets the stance: "Make an argument, not a summary."

**Claude supplies the steps.** You don't have to list each search. Claude draws search terms from whatever it finds, moves from people to their updates and from updates to the data they cite, and reconciles sources that conflict, over as many steps as the job takes. In the example, the tracker pointed to `#platform-consolidation` on Slack, where a kickoff thread identified the core team. One member's posts in `#customer-success` flagged two lost enterprise accounts, and Claude then found the churn details in a CSV on the desktop and a related email thread citing migration friction.

**The gathered context stays useful.** Once the deck exists, Claude knows the whole quarter and can draft a pre-brief, a targeted Slack message sent ahead of the meeting, for each board member. Each message centers on that person's main concern, such as revenue reconciliation for the CFO, and is personalized instead of being another cut of the same deck.